Say a dispatcher in a Claude API tool loop needs to know which file Claude asked a tool to open. Searching the serialized input for a substring is off limits: never match against that raw text, since the way slashes and Unicode characters are escaped changes from one model version to another. The dependable order is to parse first and compare second. In JavaScript the parser is `JSON.parse()`, and in Python it is `json.loads()`.

```javascript
const serialized = '{"file": "reports\\/q1.csv"}';
const input = JSON.parse(serialized);

if (input.file === "reports/q1.csv") {
  console.log("open the Q1 report");
}
```